Human confirmation is one of the precautions recommended for the computer use tool, through which Claude controls a desktop on Claude Platform. It applies to two categories. The first is any decision that might lead to meaningful real-world consequences. The second is any task that requires affirmative consent, with accepting cookies, completing financial transactions and agreeing to terms of service as examples. In both, the application asks a person to confirm.